**Q: Suppose we try Enterprise Frontier Safeguards, then change our retention settings next month. The stored request copies get wiped, yes?**

They don't. Once your organization has access to Enterprise Frontier Safeguards (EFS, in beta on Claude Platform), workspaces configured to retain data may keep copies of your API requests and responses, whether the storage is Anthropic-managed or your own bucket. Reconfiguring workspace or organization settings afterward leaves copies that were already kept in place.

A kept copy also isn't automatically readable by your team. There are two ways to see one: you connect **Safety Case and Transcript storage**, or Anthropic flags that copy for your review. This change comes with getting access, so look at which workspaces retain data before an Organization Admin accepts the terms.